Authentication, billing, and governance are the three kinds of Azure control that apply when a customer uses Claude models hosted on Azure. Anthropic's changelog tells customers: "You use Claude with the Azure authentication, billing, and governance controls your teams already use." The offering that this statement describes is Claude in Microsoft Foundry, which Anthropic announced as generally available.